After an acquisition, Tomás administers identity for two workforces: the parent company signs in through Okta and the acquired studio through Microsoft Entra ID. He hopes to add the second directory to the sign-in service that already fronts Claude Code.

That service, the Claude apps gateway, handles this case through separate instances. Each directory is a different OpenID Connect (OIDC) issuer, the identity provider address that the gateway's `oidc.issuer` setting names. To serve multiple OIDC issuers, Tomás runs one gateway instance for each.

Every Claude apps gateway is a separate deployment with its own config, so the studio's gateway gets its own `gateway.yaml` with the Entra issuer while the parent's keeps Okta. A developer who moves from one gateway to the other signs in again, since Claude Code keeps one gateway sign-in per `CLAUDE_CONFIG_DIR` directory.